**External Storage IDs on Claude Platform on AWS (beta)**

Through Claude Platform on AWS, the ID of an External Storage whose `provider_config.type` is `aws` is the ARN of its bucket rather than a string beginning with `estrg_`. An External Storage is a bucket in the organization's own cloud account that receives inference data from attached Workspaces. The ARN follows this pattern:

```
arn:<partition>:s3:::<bucket_name>
```

Here `<partition>` is the partition of the bucket's region, and `<bucket_name>` is the bucket's name.